Async tools, the Claude Messages API feature for sending a slow tool's result after the call has been answered, are eligible for zero data retention (ZDR), with restrictions for Covered Models. Used without a message thread, they add no storage of their own. Message threads are different: a thread isn't ZDR eligible, and its own retention applies to the whole conversation, including any tool calls that are still running.